`network.tlsTerminate` is the TLS termination setting of the Anthropic Sandbox Runtime (srt), a tool that enforces filesystem and network restrictions on processes at the OS level. On Windows, this setting does not need the MITM CA (the certificate authority used for that termination) in the sandbox user's certificate store. Only Schannel clients read that store, and they do not run inside the sandbox. The helpers `windowsTrustCa()` and `srt-win user trust-ca` remain available, but `initialize()` no longer checks for them.